**`artifact_id` path parameter of Delete Code Artifact**

`artifact_id` is the single path parameter of Delete Code Artifact in the Claude Compliance API. It is a string that holds the Artifact's tagged ID, which starts with `cart_`, as in `cart_abc123`. The value fills the last segment of `/v1/compliance/apps/code/artifacts/{artifact_id}` and selects the Code Artifact that is permanently and irreversibly deleted with all its versions.

```
DELETE /v1/compliance/apps/code/artifacts/cart_abc123
```